A developer supporting a finance team reviews what the TRES Finance plugin for Claude Code records about a person who submits feedback. One teammate's laptop has no git installed, and she wants to know what happens there. The plugin's `tres-request-skill-update` skill gets the submitter's git identity for the feedback record with this command:

```bash
git config user.name && git config user.email
```

Line 1 of the output becomes `agent_name` and line 2 becomes `agent_email`. For the teammate without git, the skill has a fallback: when git is not available, it uses the system username and leaves the email empty. This happens in Step 1 (Identify Submitter), alongside the lookup of the organization name.